**Q: I see two similar-looking entry point paths in the Zoom Contact Center API, one with a slash and one with an underscore. What's the difference between them?**

One is tied to a specific flow and the other is not. The path `/contact_center/flows/{flowId}/entry_points` manages the entry points of the flow whose ID you supply. It takes GET to list them (`ListFlowEntryPoints`), POST to add them (`AddFlowEntryPoints`) and DELETE to remove them (`RemoveFlowEntryPoints`).

The underscore version is a separate endpoint. `GET /contact_center/flows_entry_points` lists entry points under the operation ID `ListentryPoints`, and its path has no flow ID.

```
GET    /contact_center/flows/{flowId}/entry_points
POST   /contact_center/flows/{flowId}/entry_points
DELETE /contact_center/flows/{flowId}/entry_points
GET    /contact_center/flows_entry_points
```